A 4xx status outside 401, 403, 404, 408, and 429 is listed among Claude OpenTelemetry delivery errors as "HTTP error (another 4xx status)". Its likely cause is that the destination's endpoint, the OTLP URL that receives Claude API spans, refused the request. The size of the request and its format are two example reasons. You can see the error by hovering over **Failing** in the Claude Console's **Delivery** column.